**Q: Has any customer's security leader commented publicly on inference hooks for Claude Enterprise?**

Andrew Grimmett, Vice President of Information Security at Bandwidth, was quoted in Anthropic's August 5, 2026 announcement of the beta. "Inference hooks add a checkpoint to inspect what's flowing to Claude in real time, before the model ever sees it," he said. He added: "This lets us safely move faster on AI without giving up control." The checkpoint he describes is the core of inference hooks, Anthropic's inline data loss prevention feature, in which an organization's own server allows or denies prompts and tool call responses before they reach Claude.